Step 03, Design the agent architecture, belongs to Phase 2 of the agent playbook from Anthropic's forward deployed engineering (FDE) team. The architecture is built for the workflow as reimagined with an agent in it. It covers the triggers, the tools, the decision points, the escalation paths, and how the work splits into sub-agents and tools. For composable patterns, the FDE team reaches first for those listed in Anthropic's "Building effective agents."